The Pricing page of Claude Platform, at https://platform.claude.com/docs/en/about-claude/pricing, is the full price list for Claude models. It includes batch discounts and prompt caching rates. A model overview shows one model's figures, such as $10 per million input tokens and $50 per million output tokens for Claude Fable 5.1, while the Pricing page holds the complete list.